The dungeon-narrator bot of a tabletop role-playing community turns up the randomness of its room descriptions and trims long adventures inside its tool loop. Its volunteer maintainer wants to move to the newest major version of the Claude Python SDK over a weekend.

Python SDK v1.0, released August 20, 2026, required Python 3.10 or later, so the host's interpreter is the first check. The release also removed long-deprecated surface: the legacy Text Completions API, the `temperature`, `top_p`, and `top_k` parameters on Messages methods, and the tool runner's client-side `compaction_control`. The bot's randomness setting and its trimming option may both be on that list, and a search finds them:

```bash
grep -rnE "temperature|top_p|top_k|compaction_control" .
```

These removals were not the only changes. The v1 migration guide in the `anthropic-sdk-python` repository listed every change with before-and-after snippets, and it is worth reading before the upgrade.